Describing a function's parameters and validating data are general programming needs, and the AI community met them for tool calling by adopting an existing specification that handled both conveniently. That specification is JSON Schema. When you describe a tool's arguments for the Claude API, you are writing in a general-purpose validation format that has seen broad use for years and has no special tie to AI models or their tools.